**Q: We can't roll out Win32-OpenSSH yet, and our Windows machines lack `ssh-keygen.exe`. Can I point Claude Desktop at Git's SSH on every device in the meantime?**

As a stopgap, yes, but not on every device. For the affected devices, set `sshClientPath` to the absolute path of an `ssh.exe` that has `ssh-keygen.exe` beside it, such as the one in Git for Windows. Then quit and reopen Claude Desktop.

Three limits apply:

- Name another client only on devices with one user, not on devices that several users share.
- SSH connections fail on any device where the path doesn't exist.
- With `sshTransport` set to `system-openssh`, that `ssh.exe` also carries the connection and must meet Claude Desktop's conditions for the Git for Windows client.